A language-practice app serves some schools through Google Cloud and others through Microsoft Foundry. Its developer wants a single model setting for both, plus a way to shorten long lessons without losing the exact wording of the student's latest sentences.

Keep-tail compaction on Claude's Messages API summarizes older turns and keeps recent ones verbatim after the summary block. It is in beta and needs `compact-2026-09-04`. Claude Models on Google Cloud (Google managed) and Microsoft Foundry (hosted on Anthropic) share one list of supported models:

- Claude Fable 5.2, 5.1 and 5
- Claude Mythos 5.2, 5.1 and 5
- Claude Opus 5.6, 5.5, 5, 4.8, 4.7 and 4.6
- Claude Sonnet 5.6, 5.5, 5 and 4.6
- Claude Haiku 5.5

Any of these works on both platforms. The match does not extend to Microsoft Foundry (hosted on Azure), which supports fewer models.